**`limit` query parameter of List Work Items**

`limit` is an optional numeric query parameter on the Claude API's beta List Work Items endpoint, `GET /v1/environments/{environment_id}/work`. It sets the maximum number of work items that the call returns. The default is 20, the minimum is 1 and the maximum is 1000. This request asks for at most 50 items:

```
GET /v1/environments/{environment_id}/work?limit=50
```